**Q: Our MCP connector is already listed in Anthropic's directory. Now we're shipping a Claude plugin as well. Will people who have both end up with every tool twice?**

They won't if you reuse the URL. In the plugin's `.mcp.json`, the file at the plugin root that references your remote MCP server, enter the same URL as your directory listing. Someone who has both the connector and the plugin then sees one set of tools rather than two.

Suppose your listed server is at `https://mcp.example.com/mcp`. The plugin's file should match it:

```json
{
  "mcpServers": {
    "expenses": {
      "type": "http",
      "url": "https://mcp.example.com/mcp"
    }
  }
}
```

Leave API keys and other secrets out, since everyone who installs the plugin receives its files.